**Replacing a hand-written relay to a tool server**

A language-learning app keeps flashcards behind a remote Model Context Protocol (MCP) server. The developer wrote a client that fetches the tool list and relays Claude's calls by hand, and would like to delete it.

The MCP connector, in beta, lets the Messages API connect to the server directly. Every request carries two linked parts: `mcp_servers` describes the connection, and an `mcp_toolset` in `tools` refers to it by name.

```json
{
  "model": "claude-opus-5-6",
  "max_tokens": 1000,
  "messages": [
    {"role": "user", "content": "Which cards are due today?"}
  ],
  "mcp_servers": [
    {
      "type": "url",
      "url": "https://mcp.example.com/sse",
      "name": "flashcards",
      "authorization_token": "YOUR_TOKEN"
    }
  ],
  "tools": [
    {"type": "mcp_toolset", "mcp_server_name": "flashcards"}
  ]
}
```

The developer sends both parts again on each later request in the conversation, along with a beta header such as `mcp-client-2026-11-21`.